`managed-agents/self-hosted-sandboxes/webhook-demo/` is a directory in the GitHub repository anthropics/claude-quickstarts. It holds the single declaration of a demo agent and a self-hosted environment for Managed Agents. Five webhook-started provider demos share those two resources: `cloudflare-containers/`, `cloudflare-worker/`, `daytona/`, `modal/` and `vercel/`. All five run the same demo agent against the same self-hosted environment, and both are declared once, in `webhook-demo/`.